**Q: Why would MCP drop features that already work? What makes something a candidate for removal?**

The Model Context Protocol (MCP) specification aims to stay minimal and focused, according to SEP-2577, the proposal created on 2026-04-14 that deprecated Roots, Sampling and Logging. It names three traits that make a feature a candidate for removal: low adoption, overlap with existing alternatives, or an implementation burden that is disproportionate to the feature's value.

A working feature still has a cost when it sits in the core specification. SEP-2577 lists three such costs: it increases the burden for every client and server, it slows the protocol's evolution, and it makes the specification harder to learn. SEP-2577 states that Roots, Sampling and Logging meet these criteria.